# Self-test: stop reasons and tool quality in the Claude Messages API

Each Claude Messages API response carries a `stop_reason`, the field that says why generation ended. Answer each question before reading the explanation.

**1. An application streams a response from Claude Opus 5.6. Which event reveals the stop reason?**

A `message_delta` event does. Its `delta` holds the final value, such as `end_turn`, and the same event reports `usage.output_tokens`. The message in `message_start` has `stop_reason: null`, although it already includes `usage.input_tokens`.

**2. A research assistant uses the web search server tool and receives `pause_turn`. Should it rewrite or trim the response before continuing?**

No. `pause_turn` might appear whenever server tools are in use. The next request passes the paused response back unchanged, and the conversation picks up from there.

**3. A request with `max_tokens` of 1024 stops with `max_tokens` partway through tool use. What changes in the retry?**

The limit changes. The response was cut off because it hit that cap, so the request is repeated with a value above 1024.

**4. During development, calls to a `get_stock_price` tool often arrive malformed. What is the likely cause?**

An invalid call usually means that Claude lacked the information needed to use the tool. Expanding the `description` values in the tool definitions addresses that gap.

**5. Which setting makes every completed call conform to the tool's `input_schema`, the JSON Schema for its parameters?**

Strict tool use does, and it is enabled in the tool definition:

```json
{
  "name": "get_stock_price",
  "description": "Retrieves the current stock price for a given ticker symbol.",
  "strict": true,
  "input_schema": {
    "type": "object",
    "properties": { "ticker": { "type": "string" } },
    "required": ["ticker"],
    "additionalProperties": false
  }
}
```

A production `description` would be much longer than this one.